The integration test for a board-game rules helper asserts that every reply reuses cached tokens from the rulebook prompt. It fails on the opening question of each run, and the developer suspects a broken setup.

The test is wrong about the first turn. With cache diagnostics, the Claude Messages API feature that compares a request against the previous one, a conversation opts in by sending `"previous_message_id": null` inside the `diagnostics` object. There is no earlier message to compare, so the response's `diagnostics` field is always `null` on that turn. `usage.cache_read_input_tokens` is normally zero as well, because the prompt cache is being written rather than read. That turn needs no troubleshooting. Start the assertion at the second question, where the request passes the first response's `id` as `previous_message_id`.